**Why several Claude Code instances working together use more tokens**

When token consumption in Claude Code rises with every extra instance that is active and with the length of time each instance keeps running, the cause is the way agent teams are built. A team is made of multiple spawned Claude Code instances, and every one of these teammates carries a separate context window. To reason about what an agent team will consume, look at how many teammates are active and at the running time of each.